**Q: New to this. What do I need to put on the GitHub side for a fork of the Long-Horizon Coding Agent demo, credentials-wise?**

A: Start by creating the target repository (`<GH_OWNER>/<GH_REPO>`) and uploading all the `.github/workflows/*.yml` files to it. The deployment checklist in LEARNINGS.md of Anthropic's archived riv2025-long-horizon-coding-agent-demo repository then has you set four repository secrets:

- `AWS_ACCESS_KEY_ID`
- `AWS_SECRET_ACCESS_KEY`
- `AWS_AGENTCORE_ROLE_ARN`
- `GITHUB_TOKEN`

The last one, `GITHUB_TOKEN`, is usually auto-provided. Secrets are one part of the GitHub setup: the same checklist goes on to set repository variables and to create three required labels before the first run.